**Q: I assumed every agent and skill in the `getContextUsage()` response would point to its definition file, but some have no `path`. Is that a bug in the TypeScript Agent SDK?**

No, `path` is optional by design. On `agents` and `skills.skillFrontmatter` entries, it holds the absolute path of the file that defines the agent or skill, and it is left out when no file defines the entry. An agent passed through the `agents` option and a skill built into Claude Code are two such cases.

Where `path` does appear, it refers to the machine where Claude Code runs. The field requires Agent SDK v0.3.304 or later.